**Edge case: two added directories, both named `cli`, both with a `verify` skill. Wouldn't they both end up as `/cli:verify` in Claude Code?**

They get different commands. In Claude Code v2.1.309 or later, when two added directories share a folder name, the prefix starts with the parent folder's name. Suppose you start with these flags, each directory has a `verify` skill in `.claude/skills/`, and no `verify` skill exists elsewhere:

```
--add-dir ../a/cli --add-dir ../b/cli
```

The skill in `../a/cli` is `/verify`. The skill in `../b/cli` clashes with one in a directory added earlier, so it needs a prefix. Because both folders are called `cli`, that prefix begins with the parent `b`, giving `/b/cli:verify`.